**incident.io plugin for Claude: what's in it?**

Its marketplace listing shows six skills and a hook. The skills are `architecture`, `architecture-author`, `catalog`, `doctor`, `extensions` and `incidents`. Briefly, `architecture` answers questions about the organisation's own systems, `architecture-author` writes and maintains architecture docs, and `catalog` covers the organisation's catalog in incident.io. The `doctor` skill reviews the health of the incident.io agent estate, `extensions` sets up, explains and troubleshoots incident.io extensions, and `incidents` handles reading and changing incidents. The hook is `SessionStart`, which runs when a session starts. The plugin also bundles the official incident.io MCP server.